**`CitationsConfigParam{Enabled: anthropic.Bool(true)}` and where it goes**

`anthropic.CitationsConfigParam{Enabled: anthropic.Bool(true)}` is the Anthropic Go SDK value that enables citations for a Claude API search result, a block of text the application retrieved itself. It is assigned to the `Citations` field of the `anthropic.SearchResultBlockParam`, so the setting lives on the same block as the passage it applies to. The value of `Enabled` is written with the `anthropic.Bool` helper.

```go
&anthropic.SearchResultBlockParam{
    Source:    "https://docs.example.com/refunds",
    Title:     "Refunds",
    Content:   []anthropic.TextBlockParam{{Text: "Refunds go to the original payment method."}},
    Citations: anthropic.CitationsConfigParam{Enabled: anthropic.Bool(true)},
}
```